Suppose you start a coding task with Claude Code on your desktop and want to keep working on it from your phone on the couch, from a tablet, or from a browser on another computer. You can reach that same session, which is still running on your machine, through claude.ai/code or the Claude mobile app for iOS or Android. The Claude Code feature that makes this connection is called Remote Control, and it needs a Pro, Max, Ultra, Team or Enterprise subscription rather than an API key.